A cooking app does two jobs with one Claude model: it answers spoken questions from people at the stove, and it tags recipes in the background. The developer pushes both through a single home-made throttle, so a tagging backlog holds up the live answers.

If the live answers use fast mode on the Claude API (requests sent with `speed: "fast"`), they belong on a throttle of their own. Fast mode has rate limits separate from the standard ones, and these apply to every model with fast mode. It also has separate ramp limits, the caps on how quickly token usage on a model can grow, so fast and standard-speed traffic on the same model are tracked apart. Fast mode isn't available on Claude Platform on AWS, and it is in research preview for Claude Opus 5.